# Design note: entry points that Claude Code's launcher variable misses

`CLAUDE_CODE_PROCESS_WRAPPER` (Claude Code v2.1.208 or later) sends the processes that Claude Code starts from its own binary through an organization's required launcher. A rollout plan needs a separate answer for each entry point below.

| Entry point | Why it is unwrapped | Available measure |
|---|---|---|
| Session a user starts in a terminal | It runs as the user invoked it | A `claude` script earlier on `PATH` |
| VS Code extension chat panel | It starts outside the launcher | `claudeProcessWrapper` in VS Code settings |
| `claude-cli://` deep link | It opens a new terminal without the launcher | `disableDeepLinkRegistration`, for new users |
| `--worktree` with `--tmux` relaunch | The terminal multiplexer starts the pane | Record as uncovered |
| Claude in Chrome native-messaging host | The browser starts it | Record as uncovered |
| Any process on Windows | Windows doesn't support `exec` | Count the machine as unwrapped |

**Terminal sessions.** The `claude` script should run the launcher with the real binary, and the managed symlink must stay as installed. No double wrapping reaches the background service or its sessions, as they bypass `PATH`.

**VS Code.** `claudeProcessWrapper` goes in user or remote settings and takes either the launcher's path or a script that supplies the launcher's arguments. It has side effects, including a change to the starting permission mode.

**Deep links.** Timing decides the result. Setting `disableDeepLinkRegistration` to `"disable"` before a user's first Claude Code run stops deep links from opening sessions. A handler that is already registered stays registered, so links continue to open sessions for that user.

**Windows.** Claude Code keeps working with the variable set and only writes a warning to the debug log.